**The `server_timeout_minutes` parameter**

`server_timeout_minutes` is an optional body parameter of the beta Messages API (`POST /v1/messages`) that sets how many minutes the server works on a request. It must be an integer from 15 to 60, and the default is 60. The value acts as an upper bound and is not precise.

```json
"server_timeout_minutes": 30
```